**Quality of prompts from the Anthropic Console prompt generator**

The prompt generator in the Anthropic Console, announced on May 20, 2024, has Claude write prompt templates from a description of a task. Anthropic states that the generated prompts do not always produce perfect results. It also says that they often outperform hand-written prompts created by people who are new to prompt engineering. The templates are editable, so a user can quickly tweak one for better performance.